Converting, flattening, exporting and validating are the four jobs that each get their own script when lab instrument data is turned into Allotrope Simple Model (ASM) format. Checking the quality of ASM output falls to `validate_asm.py`, and producing standalone parser code falls to `export_parser.py`. Going from ASM to a 2D CSV is handled by `flatten_asm.py`, while the main conversion is done by `convert_to_asm.py`. All four live in the `scripts/` folder of instrument-data-to-allotrope, a skill in the bio-research plugin of Anthropic's knowledge-work-plugins repository.